**`--agent` and agent frontmatter in Claude Code**

The `--agent` flag runs an agent as the main-thread agent of a Claude Code session. Two consecutive releases widened which parts of the agent's frontmatter take effect in such sessions. Version 2.1.116 made the frontmatter `hooks:` fire, and version 2.1.117 followed by loading the frontmatter `mcpServers`, the MCP servers that the agent declares.

```
--agent <name>
```